**Risk register for an application that exposes Claude's text editor tool**

The text editor tool on the Claude API (`text_editor_20250728` for Claude 4 and later models) lets Claude request file operations that your application performs. Each request is a `tool_use` block named `str_replace_based_edit_tool`. Two fields of its `input` decide what happens: `command` selects `view`, `str_replace`, `create` or `insert`, and `path` selects the target. Because one tool name covers all four operations, the name alone does not tell a read from a write.

| Area | Risk | The application's duty |
|---|---|---|
| Security | The tool has access to the local filesystem. | Implement proper security measures. |
| Backup | An important file is edited by mistake. | Always create backups before allowing edits to important files. |
| Validation | A bad input causes an unintended change. | Validate all inputs. |
| Unique matching | A replacement alters text that wasn't the target. | Make sure each replacement matches exactly one location. |

The `path` value deserves its own entry. Directory traversal means that a path leads outside the directories the application meant to expose. Since the path comes from Claude's tool call and is applied to your own filesystem, the application should validate it to prevent traversal.

These duties become code in the security step of the implementation, which adds four measures:

1. File paths are validated against directory traversal.
2. Backups are created before changes are made.
3. Errors are handled gracefully.
4. Permissions are checked.